Wei has a working Python function that does sums for a landscaping estimate bot, but no idea how to describe it so that Claude knows it exists and what to send it. The Claude API handles this with a tool definition, a dictionary with three keys: `name`, `description` and `input_schema`.

The Claude Cookbook calculator recipe, published April 3, 2024, defines its tool like this in Python:

```python
tools = [
    {
        "name": "calculator",
        "description": "A simple calculator that performs basic arithmetic operations.",
        "input_schema": {
            "type": "object",
            "properties": {
                "expression": {
                    "type": "string",
                    "description": "The mathematical expression to evaluate (e.g., '2 + 3 * 4').",
                }
            },
            "required": ["expression"],
        },
    }
]
```

The schema describes an object with one string property, `expression`, and lists it under `required`. Wei can follow the same shape for his estimating function.